A modified app, a custom client, or a browser that conceals its identity falls outside what Claude's mobile blocking is built to stop, because that blocking is a policy control aimed at official Claude apps and mobile browsers. Organizations wanting firmer enforcement add SSO, device management, and IP allowlisting, which is a public beta for Enterprise plans. Those measures are used alongside the Mobile app restriction setting on Team and Enterprise plans.